**When plain text is the wrong kind of answer**

A question such as "What is the weather in Dallas, TX?" is best served by a weather function that the application already has. The Claude API lets the model respond with instructions and parameters for calling such a function when appropriate, instead of prose. It decides when and how based on JSON schemas that you define for your tools. This feature, available through the Anthropic Java SDK, is called tool use.